**The reference Compose approach for MCP tunnels: scope and responsibility**

Anthropic's reference approach for installing MCP tunnels (Claude Platform, research preview) with Docker Compose places the tunnel stack, meaning the set of containers that operate the tunnel, on one host in hardened form. For availability, that configuration can be replicated to more hosts. It is offered as one approach only, and adapting it to meet an organization's security requirements is the job of whoever deploys it.